**Q: I thought our committed `.claude/settings.json` only mattered on developers' laptops. Does a Claude Code cloud session see it?**

It isn't limited to laptops. Claude Code cloud sessions outside a project's threads read the repository's committed `.claude/settings.json` too. The reason is where the session begins: a cloud session with one repository starts inside the clone, so the file at the top of that repository applies there as well.

Keep both conditions in mind. The behavior is described for cloud sessions that are outside a project's threads and that have a single repository. When you review a change to the team's settings file before committing it, count those cloud sessions among the places it will apply.